**New AI regulations and AI-policy drift**

If a new AI regulation appears, `/ai-governance-legal:reg-gap-analysis` compares it with the user's current governance posture; this is the AI Reg Gap Checker. Drift in AI policy is found by going back over saved work, namely AI impact assessments (AIAs), triage results and vendor reviews, and `/ai-governance-legal:policy-monitor` does that sweep under the name AI Policy Monitor. Both come from the `ai-governance-legal` plugin in Anthropic's Claude for Legal.